**Q: How can I log how many pages Claude fetched during a Messages API request?**

Read `server_tool_use.web_fetch_requests` from the response's `usage` object. It counts the calls made to the web fetch tool, which retrieves webpage and PDF content, and it sits next to the token fields:

```json
{
  "usage": {
    "input_tokens": 25039,
    "output_tokens": 931,
    "cache_read_input_tokens": 0,
    "cache_creation_input_tokens": 0,
    "server_tool_use": {
      "web_fetch_requests": 1
    }
  }
}
```

This response reports one fetch, along with 25,039 input tokens and 931 output tokens. The count does not translate into a separate fee on the Claude API: web fetch adds no charges beyond standard token costs, so `input_tokens` and `output_tokens` are worth logging with it.